**I run four or five Claude Code agents at once and my tmux setup is a mess. Was agent view built with that kind of problem in mind?**

Yes. When Anthropic announced agent view for Claude Code on May 11, 2026, it framed the feature around exactly this situation. Its announcement said that people running agents in parallel had probably been juggling multiple terminal tabs, a tmux grid, and "an overloaded mental ledger of what you need to tackle next." Agent view is Anthropic's answer: a single place in the Claude Code CLI where all of your sessions are listed, so tracking them no longer depends on scattered tabs and memory.